A newsroom lets only editors publish through its article tools, and the MCP gateway decides by looking at who started the agent's session. Some requests show up with no person named, and the developer considers letting them through.

In self-hosted Claude Managed Agents with single sign-on, a tool call's agent identity token (a short-lived JWT naming the agent) can name the session's creator in `actor_sub`. The claim isn't guaranteed. Tokens such as these can lack it:

* the token of a tool listing
* the token of a subagent's call
* every token of a session created by the server API key

When a rule depends on the caller, the gateway should refuse a tool call that has no `actor_sub`. For the newsroom, a publish call without the claim gets rejected, whether it comes from a subagent or from a session that the server API key created.